**Conversation history and console output differ in the sample async loop**

What the user reads and what goes back to Claude aren't the same thing in the sample Python loop for async tools on the Messages API. The screen gets `text` blocks only, which leaves out any text delivered in a `thinking` block. The history keeps every block, since a response may include thinking blocks. Follow the same storage rule in your own async loop: append each response's whole `content` to `messages`.